Hoping to build a personal research archive, a self-directed investor plans to send Claude one giant request: "Get all available historical data for the entire S&P 500." What he really wants is to compare a handful of software stocks.

The giant request is likely to fail or to give unusable results, because the volume of data involved is so large. For financial analysis with Claude, a manageable request targets a specific peer group, defines the metrics and sets a reasonable time frame:

```
Retrieve the last 8 quarters of revenue and EBITDA margin for these 5 software companies: CRM, NOW, WDAY, TEAM, and ZM
```

The prompt lists five companies by ticker, asks for two metrics and covers eight quarters. That fits the general guideline of 3-5 companies for detailed analysis, and it addresses the software comparison he set out to make.